The Agent SDK, one of Anthropic's tools for building on Claude, is not yet offered for Ruby. A Ruby project talks to the Claude API through the Anthropic Ruby SDK (the `anthropic` gem) instead. That SDK includes a tool runner, reached through the `beta` namespace of the client as `client.beta.messages.tool_runner()`. Because the tool runner is in beta, its status differs from that of ordinary calls such as `client.messages.create`, which sit outside the `beta` namespace.